After editing a tool's input definition in the healthcare plugin's contracts engine, a developer sees his reader agents die on launch. The server reports nothing wrong, and listing its tools looks perfectly normal.

The contracts `verify` skill in anthropics/healthcare describes this pattern. Tool schemas on the documents server, the local MCP server behind the contracts skill, must be JSON Schema draft 2020-12. According to the skill, the API validates the schemas when an agent spawns, so a bad one shows up as this message:

```
agent terminated early: input_schema is invalid
```

It never appears as a server error, and never in a plain `tools/list` call. A clean tool listing therefore doesn't clear his edit. He should check whether the schema he changed still comes out as draft 2020-12.